**Wasn't Skillfully's pick of Claude purely a technical decision about performance?**

Performance was only the first of two reasons. The second, per Anthropic's case study on the recruiting company, concerned mission and corporate form. Skillfully is a public benefit corporation dedicated to creating a more meritocratic job market, and Anthropic is a public benefit corporation too. CEO Brett Waikart said, "It's not a small thing that Anthropic is also a public benefit corporation. We focus on human-centric hiring, they focus on human-centric AI." He also described inclusivity and accessibility of opportunity as being in Skillfully's DNA. The case study says this shared commitment to responsible innovation made Claude the clear choice for the platform.